**On-call runbook: four reports about multiagent sessions**

Scope: Claude Managed Agents (beta) sessions where a coordinator agent spawns subagents from its roster, each in a child thread.

**Report: "The coordinator delegated, but no result came back with the spawn."**
This is normal behavior. Delegation does not block: the spawn completes immediately while the subagent starts working. Look for the subagent's report in a subsequent coordinator turn before escalating.

**Report: "A subagent has `web_fetch`, yet nothing it requests succeeds."**
Read the error code. When all `web_fetch` or `web_search` calls fail with `url_not_allowed`, compare the subagent's `allowed_domains` with the coordinator's. Allow-lists are intersected across the agents involved, so two lists with no domain in common leave a tool that exists but can reach nothing. Adjust the lists until the subagent's fits entirely within the coordinator's.

**Report: "One site is refused, and the subagent's own settings don't block it."**
Inspect `blocked_domains` on the coordinator and on any agent that called this subagent. Block-lists are merged by union, so an entry on any of them is enough. Check the allow-lists as well, since a site absent from one of them drops out of the intersection. The coordinator's current lists are the ones in force.

**Report: "Only two subagents are busy, but the session has no room for another."**
Count all child threads, including those that have gone quiet. The maximum is 25 per session, and idle ones are part of the total. Archive the threads whose work is finished. Threads are persistent, and the coordinator can send a follow-up to an earlier subagent that still has its prior turns, so confirm that a thread is really done before archiving it.